Work from a worker that was cut off is handed to its replacement with a caution: "use whatever in it you can check yourself, trust none of it as established". The replacement reads DIR/{Q}.partial.md after its task file, then writes a complete answer of its own to DIR/{Q}.answer.md and closes it with `=== END OF ANSWER {Q} ===`. Here {Q} is the query stem and DIR the run directory. This paragraph is included only for a query that the wave's most recent `answers` run of the bookkeeping script marked "partial", under the rules of `/math-proof:siege` in the math-proof plugin for Claude Code.